Claude Opus 5.5 can be given a house style in two ways that Anthropic suggests. One is to paste brand or writing guidelines into the request. The other is to point Claude to one's best existing decks and ask it to match them; the decks might sit, for example, in a Google Drive folder that Claude can reach through a connector, a link to work files and systems. Anthropic says to expect a few rounds before the result is exactly right.